**`~/.claude/settings.local.json` in Claude Code**

`~/.claude/settings.local.json` has local scope even though it lives under your home directory. Claude Code reads it only in sessions started in the home directory itself, not in every project. Starting there skips the workspace trust step for the file but doesn't widen its scope. Permission rules meant for all your projects belong in user settings: `~/.claude/settings.json`, or `$CLAUDE_CONFIG_DIR/settings.json` when `CLAUDE_CONFIG_DIR` is set.